Every few weeks a costume-rental company plugs another partner theater's inventory service into its agent, and each time someone forgets to update the list of permitted hosts. Session creation then returns a 400 error until the list is edited.

The agent runs on Claude Managed Agents (beta), with each partner declared as a Model Context Protocol (MCP) server, an external tool service. Its environment uses `limited` networking, where session creation fails if a declared MCP server's host is absent from `allowed_hosts`. Setting `allow_mcp_servers` to `true` in the environment's networking turns that check off, so an unlisted MCP host no longer causes the 400 error. The field is `allowMcpServers` in Java, `allowMCPServers` in PHP, `AllowMcpServers` in C# and `AllowMCPServers` in Go.

Other failures remain possible. Session creation still fails if the organization has turned off the MCP connector, and unreachable servers or rejected credentials still appear as `session.error` events.